"Primary working directory: /repo/worktrees/x (was /repo)" is a complete update: it gives the new value and the old one, and it is added at the end of the conversation. The original statement of the directory, made once in the first user turn or in a `role: "system"` message appended after that turn, is left as sent. Claude API models with preserved thinking, for instance Claude Haiku 5.5 and Claude Mythos 5.2, invalidate the thinking blocks that follow an edited turn, so session facts are never corrected in place. An appended update of this kind is called a delta.